Reclaim.ai, a scheduling entry in the Claude marketplace, names two calendar services that it supports: Microsoft Outlook and Google Calendar. This claim comes from the Reclaim.ai listing itself, which presents the product as advanced scheduling for personal and work calendars and pairs its support for these two services with workflows such as finding meeting times.